Opening a matter with a short intake that produces `matter.md`, viewing all matters with status and active flag, choosing the active matter, archiving one, and stepping back to practice-level work only are five tasks, and the employment-legal plugin in Anthropic's claude-for-legal repository gives each its own command, in that order:

```
/employment-legal:matter-workspace new <slug>
/employment-legal:matter-workspace list
/employment-legal:matter-workspace switch <slug>
/employment-legal:matter-workspace close <slug>
/employment-legal:matter-workspace none
```

Here `<slug>` is the matter's short name. All five are subcommands of the matter-workspace skill, whose argument hint reads `<new | list | switch | close | none> [slug]`.